**Does a months-long Claude Code session expire all at once?**

*I pictured retention deleting a whole Compliance API session on a single day. Is that how it works for sessions on people's machines?*

It expires piece by piece. The Compliance API, whose session endpoints are limited to Claude Enterprise organizations, captures a local session (one running on a user's machine) as the series of Claude API inference calls the client makes, and each call ages out individually.

The two UTC timestamps reflect this. `created_at` marks the earliest call still retained, so it slides forward as the oldest calls expire. `updated_at` marks the latest call and is unaffected by that trimming. When the final call passes the retention period too, the session stops being returned at all.